Market-research agents at a consultancy share one deployment of self-hosted Claude Managed Agents. Their model calls pass through an `anthropic-messages` model gateway that refuses any request offering the model web access. The team is upgrading from 0.16.0 and wants to keep the gateway as it is.

On an upgrade from 0.16.0 or earlier, model calls from the new release can fail if such a gateway rejects web tools. The fix is to delete every `web_tools` setting.

Deleting them affects agents in two different ways. An agent that names a web tool and leaves that tool on is refused by the server, so the problem is visible. All other agents lose the web tools with no error at all. Since nothing will flag the second group, the consultancy reviews which research agents depend on web tools before removing the settings.